**Where floor view colours come from, and what happens with no layout**

A legend noting default thresholds means the plant has not yet confirmed an `OEE thresholds` line in its profile; that line is what the colours on the floor schematic follow. A single line in place of the schematic means no layout is on file, and it tells the reader how to create one. Guessed drawings are ruled out for runs with nobody attending, and so are setting up, editing and re-mapping a layout. All of this is specified for the floor view of `daily-production-report`, the morning production report skill in Claude for Manufacturing.